**Does every `ant` subcommand have its own option for the server address, or is there a shared one?**

A shared one exists. `--base-url` is one of the global flags of the Anthropic CLI (`ant`), alongside `--format`, `--transform`, `--max-items` and `--debug`, and it overrides the API host that the command calls:

```sh
ant models list --format json --base-url https://api.anthropic.com
```

The environment variable `ANTHROPIC_BASE_URL` is the other way to override the host. One version detail applies to it: from `ant` 2.17.0, passing `--profile <name>` to choose a stored credential profile makes the request ignore `ANTHROPIC_BASE_URL`.